**Lowering the output ceiling for two Opus models**

A localization firm translates game scripts with `claude-opus-4-6` through a model gateway. Once it upgraded self-hosted Claude Managed Agents from 0.16.0 to 0.20.0, the gateway began throttling calls because they ask for room to produce 128,000 output tokens.

A per-model setting addresses this. Deployments that come from 0.16.0 or earlier and use `claude-opus-4-6` or `claude-opus-4-7` through a model gateway or Amazon Bedrock can lower the request size. Under `models.settings`, set `max_tokens: 64000` for those models.

The change is conditional. It is needed only if requests for 128,000 output tokens are refused or throttled at the gateway or on Amazon Bedrock. A deployment whose gateway accepts requests of that size has no reason to make it.